**Q: When I call an endpoint through `@zoom/rivet`, I pass the path, query and body as three separate arguments, don't I?**

No, they go together in a single object. In Zoom's Rivet JavaScript package, endpoint wrappers are called with this pattern:

```
client.endpoints.<group>.<operation>({ path, query, body })
```

The call starts at `client.endpoints`, then names a group and an operation within it. The angle-bracketed `<group>` and `<operation>` are placeholders that you replace with real names. The one argument is an object with the keys `path`, `query` and `body`. This is the shape given in the Rivet Reference Map, a reference file of the rivet-sdk skill in the partner-built Zoom plugin for Claude, kept in the GitHub repository anthropics/knowledge-work-plugins.